**Q: My agent's code calls the Claude API from its own sandbox and some requests get rejected. Is there a pattern to which ones fail?**

There is. In Claude Managed Agents, which is in beta under the header `managed-agents-2026-04-01`, certain Claude API calls fail when they come from inside a `limited` cloud sandbox. The status code depends on who owns the key: the session's organization or another organization. Creating an agent, for instance, returns 400 with a key from the session's organization and 400 or 403 with another organization's key. Anthropic's published tables of failing calls do not cover every call that the API rejects, so a call missing from them is not guaranteed to succeed.